When a conversation in Zoom Revenue Accelerator needs a different host ID, the change is made with PATCH on `/zra/conversations/{conversationId}/update_host`, an operation identified as `UpdateConversationhostid2NewHostidByConversationId`. Retrieving a user's playlist is addressed by user ID instead: the request is GET `/zra/users/{userId}/conversations/playlists`. The partner-built Zoom plugin for Claude lists that second operation in its endpoint inventory as `getUserPlaylists`.